Summary metrics come first in the bond portfolio report that Claude is told to write with the partner-built LSEG Financial Analytics Plugin, and separate sections on composition, cashflows and risk analysis follow them. Across those sections the reader gets composition breakdowns, a cashflow waterfall, curve exposure, and a table of profit and loss (P&L) by scenario that includes the risk contributors. This layout is set by the final step and output format of the `/review-fi-portfolio` command.